**Lab exercise: watch the remaining request count during a two-turn conversation (C#)**

*Goal.* Run two Claude API calls with the Anthropic C# SDK, add an instruction before the second, and print a rate limit header from the second response.

*Steps.*

1. Start a `List<MessageParam>` with one user message and call `client.Messages.Create`.
2. Append the reply as an `AssistantMessageParam`, constructing every `ContentBlockParam` from the `Json` of a response block.
3. Append the next `UserMessageParam`, and straight after it a `SystemMessageParam`, the type for a system instruction sent mid-conversation.
4. Repeat the call with the same `System` text, this time through `client.WithRawResponse`, which returns the HTTP response.
5. Read a header, then await `Deserialize()` to obtain the `Message`.

*Solution.*

```csharp
using System;
using System.Collections.Generic;
using System.Linq;
using Anthropic;
using Anthropic.Models.Messages;

AnthropicClient client = new();

List<MessageParam> messages = [new UserMessageParam { Content = "Review process() in utils.py." }];
var first = await client.Messages.Create(new MessageCreateParams
{
    Model = "claude-opus-5-6", MaxTokens = 1024, System = "You are a code reviewer.", Messages = messages,
});

messages.Add(new AssistantMessageParam { Content = first.Content.Select(b => new ContentBlockParam(b.Json)).ToList() });
messages.Add(new UserMessageParam { Content = "Now review the calling code." });
messages.Add(new SystemMessageParam { Content = "From now on, include type annotations." });

using var response = await client.WithRawResponse.Messages.Create(new MessageCreateParams
{
    Model = "claude-opus-5-6", MaxTokens = 1024, System = "You are a code reviewer.", Messages = messages,
});

if (response.TryGetHeaderValues("anthropic-ratelimit-requests-remaining", out var values))
{
    Console.WriteLine(string.Join(", ", values));
}

Message second = await response.Deserialize();
Console.WriteLine(second.ID);
```

*Check your work.* The `System` argument should read "You are a code reviewer." in both requests. The system message should be the last item in the list, immediately after the user turn. The header name should begin with `anthropic-ratelimit-`, the prefix that the Claude API's rate limit headers share.